**Q: I created the webhook-demo agent from claude-quickstarts and now want to reword its prompt. If I re-apply, I'll end up with a second, duplicate agent, right?**

You won't. Edit `webhook-demo.md`, either the system prompt text or the frontmatter that holds the configuration, and run the command again from the `webhook-demo` directory:

```sh
ant apply .
```

This publishes a new version of the same agent. It works because `claude-lock.json` remembers which resources the files became, including the agent's ID and version. The anthropics/claude-quickstarts repository ignores that lock file, since every reader creates their own resources, but its README advises committing `claude-lock.json` in a project of your own.